**Annotated listing: a SPIFFE token provider in the Anthropic Python SDK**

This module builds a Claude API client that authenticates by Workload Identity Federation. It fetches the workload's JWT-SVID, the signed SPIFFE identity token, straight from the SPIFFE Workload API.

```python
import os
import anthropic
from anthropic import WorkloadIdentityCredentials
from spiffe import JwtSource                                   # (1)

jwt_source = JwtSource()                                       # (2)

def fetch_jwt_svid() -> str:                                   # (3)
    svid = jwt_source.fetch_svid(audience={"https://api.anthropic.com"})  # (4)
    return svid.token

client = anthropic.Anthropic(
    credentials=WorkloadIdentityCredentials(
        identity_token_provider=fetch_jwt_svid,                # (5)
        federation_rule_id=os.environ["ANTHROPIC_FEDERATION_RULE_ID"],
        organization_id=os.environ["ANTHROPIC_ORGANIZATION_ID"],
        service_account_id=os.environ["ANTHROPIC_SERVICE_ACCOUNT_ID"],
        workspace_id=os.environ.get("ANTHROPIC_WORKSPACE_ID"),
    ),
)
```

1. The `spiffe` import comes from py-spiffe. A Workload API client library like this one is what makes the spiffe-helper sidecar unnecessary. Go has a mature counterpart in go-spiffe. The pattern cannot be ported to Java, because the Anthropic Java SDK accepts no token provider and must read the token from a file.
2. `JwtSource()` opens a connection to the SPIRE Agent socket whose location is given by `SPIFFE_ENDPOINT_SOCKET`.
3. The provider has no parameters and returns a `str`. It therefore returns `svid.token`, the token text, rather than the `svid` object.
4. The braces are deliberate: `audience` is a set of strings.
5. The function itself is passed, with no parentheses. The SDK invokes it ahead of each token exchange, so the SVID presented to Anthropic is always unexpired. File mode reaches a similar result differently: the SDK rereads `ANTHROPIC_IDENTITY_TOKEN_FILE` at each exchange and picks up the latest rotated SVID.

The remaining four arguments identify the federation rule, organization, service account and workspace, each read from its environment variable.